`computer_20251124` and `computer_20250124` are the two earlier versions of Claude's computer use tool, which gives Claude screenshot, mouse and keyboard control of a desktop. Both are available in beta alongside the newer `computer_toolset_20260801` toolset. Each version has its own beta header, and that header must accompany every request that declares the tool:

| Tool version | Beta header |
| --- | --- |
| `computer_20251124` | `computer-use-2025-11-24` |
| `computer_20250124` | `computer-use-2025-01-24` |